Server-managed settings are the form of organization-managed settings that reaches Claude Code cloud sessions, with the caveat that which cloud sessions receive them depends on the surfaces those settings cover. Managed configuration installed on your own device behaves differently. A `managed-settings.json` file or an MDM profile on that device doesn't reach a cloud session, because the session runs on another machine in a cloud environment.